**Q: I build a lot of pivot tables on top of review grids and I sort constantly. Does the claude-for-legal tabular-review skill do anything in Google Sheets to keep that manageable?**

Its Google Sheets spec has two recommendations that help. The first is to define a named range over each column, so that downstream formulas such as pivot tables and conditional counts are readable.

The second concerns color coding. If a hidden `_state` column is written for each data column, conditional formatting rules can drive the cell colors from it. The tabular-review skill, part of the corporate-legal plugin in Anthropic's claude-for-legal repository, describes this as cleaner than per-cell formatting and notes that it survives sorting.